The bash tool, which lets Claude ask an application to run shell commands, is commonly applied to testing and building software. Two typical command lines show the pattern:

```bash
pytest && coverage report
npm install && npm run build
```

The first runs a test suite and reports coverage. The second installs a project's dependencies and then builds it. In both cases Claude supplies the command through the Claude API, and the developer's application executes it and returns the output.